**Q: I'm reading through the Slack bridge for Claude Managed Agents in Anthropic's claude-quickstarts repo. What calls into it, and which call brings the agent's answer?**

A: Two webhooks call the bridge in `managed-agents/slack`, and neither one brings the answer. Slack posts to `/slack/events` whenever someone @mentions the bot, with a payload containing `channel`, `ts`, `thread_ts`, `user` and `text`. Anthropic posts to `/managed-agents/webhook` when the agent's session goes idle, and that payload carries only the session ID. Both calls are signals with IDs attached. The agent's output appears in neither payload, so the bridge has to fetch it separately after the idle signal arrives.